# Troubleshooting Claude Code model selection on Amazon Bedrock, Google Cloud's Agent Platform, and Microsoft Foundry

The entries below mention `availableModels`, the allowlist that administrators place in managed or policy settings to limit which models users can select.

**Claude Code reverts right after you pick a model.**

```text
Switched back to Opus 4.8 because Opus 5.5 is not available to you on Amazon Bedrock
API error: 403 ...
```

Claude Code sent a test request for the model you chose, and the cloud provider refused it. An LLM gateway's refusal produces the same kind of message. Resolve the error at the end of the message, then pick the model again or run `/model` with your provider's ID for it.

**A model ID in `availableModels` has no row in the `/model` picker.**

On these three providers, Claude Code adds a row for a listed ID only when the ID starts with `anthropic.`, the prefix that Mantle model IDs carry. For any other listed version without a built-in row, also add it to a `modelPicker` lineup, which accepts IDs in your provider's format.

**The session moved to a model that isn't on the allowlist.**

Availability fallback on these providers can choose a replacement outside a prefix-matched allowlist. Set `enforceAvailableModels` in managed settings as well to keep the replacement on the list.

**Auto mode classifier requests run on an unlisted Opus model.**

From Claude Code v2.1.210, when the allowlist excludes the default classifier model, the requests that would use it run on the session model, or on an Opus model in Fable sessions. Outside the Anthropic API, that Opus fallback is the model in `ANTHROPIC_DEFAULT_OPUS_MODEL`, or Opus 5 otherwise, and the allowlist is not consulted.